Three sheets or four: the number depends on whether a payroll connector is connected. Without one, the workbook carries the formatted ledger figures on `P&L`, matched and flagged transactions next to each other on `Reconciliation`, and open flags like missing receipts or uncategorized lines on `Action Items`. With one, a `Payroll` sheet compares the totals pulled in the Step 5a payroll cross-check against the payroll expense in the ledger and reports the difference. This is the layout of the close packet workbook from month-end-prep, a skill in Anthropic's Small Business plugin.